Wei noticed something inconsistent while testing a pre-run check for Claude Code. When he made the check hang, Claude's call was refused. When he deleted the check's script entirely, the call moved forward. He never configured what should happen on failure.

That pattern is the default in Code Mode, the experimental Claude Code feature in which Claude makes tool calls from JavaScript. On v2.1.329 or later, a `command` or `http` `PreToolUse` hook with no `onFailure` value treats the two cases differently. If the hook times out, the call from code is refused. If the hook fails another way, such as a missing script, the call goes on to permission checks, with rare exceptions. For one outcome in both cases, Wei can set `onFailure` explicitly: `"onFailure": "block"` refuses the call either way, and `"onFailure": "continue"` passes it on to permission checks either way.